To let a member with the "Custom" role see usage analytics, Claude Code analytics, and feature adoption metrics in a Claude Enterprise organization, or to let them create and view surveys, grant their custom role the Analytics admin permission. View is the only level this area can be granted at, since it has no Manage option. A member looking for the page should open the user menu and choose Analytics, because organization settings is not the route to it.